`prUrlTemplate` and `CLAUDE_CODE_HIDE_CWD` were both added in Claude Code 2.1.119. `prUrlTemplate` is a setting that points the PR (pull request) badge in the footer at a custom code-review URL instead of github.com. `CLAUDE_CODE_HIDE_CWD` is an environment variable that hides the working directory in the startup logo. One is configured as a setting and the other through the environment.